A regulatory affairs specialist at a device company has a reported complication on her desk and must decide whether it counts as a surprise in the formal sense. The clinical trial protocol template in the clinical-trial-protocol skill of Anthropic's anthropics/healthcare repository gives a definition. An adverse event or suspected adverse reaction is "unexpected" if it is not listed in the Investigator's Brochure (IB), package insert or device labeling, or if it is not listed at the specificity or severity that has been observed.

She therefore asks two questions: whether the labeling lists the complication at all, and whether it lists it as specifically and as severely as it occurred. The definition also covers trials where an IB is not required or available. In that case the event is unexpected if it is not consistent with the risk information described in the protocol, as amended.